On the first morning of a rebranding project, an agency art director draws two columns on the whiteboard, one for the team and one for AI, and begins sorting tasks into them. Nobody has yet agreed on what the client's problem is, and half the room has never used the tool.

What he is doing has a name in Claude Academy's AI Fluency for Creative Work course: Task Delegation, the step of Delegation that assigns the work. The course puts it last of three. Problem Awareness comes first, so the team gets clear on the problem it is actually solving. Platform Awareness comes second, since nobody can decide what to hand to a tool they do not understand. The director should hold his columns until both steps are done, and then fill them in.